**Q: Which headers go on a memory store update request in the Claude API? I can never remember the beta string.**

The beta value shown in Anthropic's example requests for Update a Memory Store (`POST /v1/memory_stores/{memory_store_id}`) is `agent-memory-2026-07-22`. The endpoint lists three headers, all marked optional: `anthropic-version`, `anthropic-beta` and `anthropic-workspace-id`. The examples send the first two like this:

```
anthropic-version: 2026-10-21
anthropic-beta: agent-memory-2026-07-22
```

They also include `Content-Type: application/json` and credentials for the platform being called. Among the examples, the one for Claude Platform on AWS is where `anthropic-workspace-id` appears.